**The `provenance` field**

`provenance` describes how the content of a Compliance API local session message was captured, in transcripts of sessions that Claude Enterprise users run on their machines. It is `null` in the common case, verified content captured by the Claude API. Otherwise it is an object whose `type` is `content_unavailable`, `client_asserted` or `synthetic_marker`:

```json
"provenance": {
  "type": "synthetic_marker"
}
```

Such records count as present but unavailable or unverified, not as missing. Clients should tolerate types and reasons that they don't recognize.